**Q: What's the pip command to move the `anthropic` Python package from 0.x to 1.x?**

Run this:

```sh
pip install --upgrade "anthropic>=1,<2"
```

The range `>=1,<2` selects a v1 release of the Anthropic Python SDK and stops short of version 2, which is a separate upgrade with its own migration guide in the Claude API docs. Check your interpreter first, because v1 needs Python 3.10 or later. The release also contains breaking changes, such as the move of the HTTP layer from `httpx` to `httpx2` and the removal of the legacy Text Completions API, so plan to review your code after installing.